**Upload and replace** restores missing files to an uploaded skill in Claude Desktop for Claude for Government. It is needed because a skill uploaded before Claude Desktop 2.19675.1 kept its instructions, the `SKILL.md` file, and none of its other files. To recover them, update the app, upload the original file again, and select **Upload and replace**. This overwrites any changes that were made to the skill.